**Q: We already have error handling built around `mcp-inspector --cli`. Must we rewrite it to use mcpdo?**

The failure reporting matches. When a command fails, `mcpdo` writes the same single-line JSON error envelope to stderr as the one-shot MCP Inspector CLI, and it uses the same exit codes and the same `code` names. Logic that reads stderr, parses the line as JSON and branches on the exit code or `code` value works from the same set of values.

The two tools differ in lifecycle instead. `mcp-inspector --cli` connects, runs one `--method` and disconnects, whereas `mcpdo`, which is experimental, connects once and runs many commands against a named connection held by a daemon.